An operations manager at a logistics firm had connected her presentation software to Claude some time ago. She now wants to add the newer option for making slides in the chat, and she is unsure whether to leave the earlier connection in place.

The Claude marketplace listing for the new Beautiful.ai plugin answers this directly: "Disconnect the old Beautiful.ai connector to avoid duplicate tools." Two things are involved. The plugin is the new offering, which builds and edits presentations with the user in the chat. The connector is the older Beautiful.ai link that she already has. The reason the listing gives for removing the connector is to avoid ending up with duplicate tools. Her step, when she adopts the new Beautiful.ai plugin, is to disconnect the old Beautiful.ai connector.